**Q: What does my scRNA-seq reference need to contain for DestVI deconvolution?**

It needs two things: raw counts and cell type annotations. DestVI is the scvi-tools method that estimates cell type proportions at each spatial spot, and it relies on a single-cell reference to do so.

The scvi-tools skill in Anthropic's bio-research plugin loads the reference with scanpy's `sc.read_h5ad`, reads the annotations from `obs['cell_type']`, and copies the counts into `layers["counts"]`:

```python
adata_sc = sc.read_h5ad("reference_scrna.h5ad")

print(f"Reference cells: {adata_sc.n_obs}")
print(f"Cell types: {adata_sc.obs['cell_type'].nunique()}")
print(adata_sc.obs['cell_type'].value_counts())

adata_sc.layers["counts"] = adata_sc.X.copy()
```

The print statements report the number of reference cells, the number of cell types and the cell count per type. The `counts` layer and the `cell_type` column are later passed to CondSCVI, the reference model that DestVI requires.